A pending-call list, built after reconnecting to a Claude Managed Agents session with async tools (beta), starts from custom tool calls plus calls whose `evaluated_permission` is `ask`. Java and PHP spell the field `evaluatedPermission`, and C# and Go spell it `EvaluatedPermission`. Each call gets one entry, because the primary thread also lists its subagents' calls. A call is dropped when it has a result on the thread that made it. A built-in or MCP call is also dropped when it has a confirmation on that thread.